**Choosing how Claude lays out financial results**

The findings of a financial analysis can arrive as rows and columns, as a short list of points, or as written prose. If you know which shape suits your work, ask Claude for it in the request: a comparison of margins across several companies could end with an instruction to show them in a table. Table, bullet points and narrative are examples of output format preferences.